**Mentoring conversation: "Why is my laptop still on the admin profile?"**

*New engineer:* Yesterday I logged in to the `ant` CLI with `--profile admin` to get the `org:admin` scope for Claude API administration. Today `ant auth status` lists that scope, and I passed no profile.

*Mentor:* That command reports what the active token carries, so `admin` is your active profile, meaning your default. Any `ant auth login` that names a profile also activates it.

*New engineer:* Is that a problem? My calls work.

*Mentor:* A profile's scope set rides on every token it mints, so your ordinary inference is going out with admin privilege. The point of a separate `admin` profile is to keep daily work on an unprivileged one like `default` and to switch deliberately with `--profile` or `ANTHROPIC_PROFILE`.

*New engineer:* What should I have done?

*Mentor:* Run `ant profile list` before the login and note which entry has the `*`. Afterwards, run `ant profile activate <profile>` with that name. If no entry was marked, or the marked one was the privileged profile, activate a different one from the list.

*New engineer:* Couldn't I log out of everything?

*Mentor:* `ant auth logout --all` removes every profile and every credential, including the ones you use daily. Reserve it for the case where you have no other profile to activate, and run it in this form:

```sh
env -u ANTHROPIC_BASE_URL ant auth logout --all
```

You have `default`, so this is enough:

```sh
ant profile activate default
ant auth status
```